# Comparing four causes of CI test trouble in the On-Call Kit's example correlation table

The example test-failures triage reference in Anthropic's On-Call Kit (anthropics/oncall-kit) contains a correlation table of mined "if you see X and Y, it means Z" rows. Its columns are If you see, And, It usually means, and Then. Each row carries provenance, meaning how many times the pattern was seen and in which incidents. All rows, counts and incident IDs are fictional examples.

| Pattern | Usual meaning | Step | Seen |
|---|---|---|---|
| Executed-test count dropped, and a skip/filter config or flag changed | Over-matching filter silently skipping tests | Propose reverting it; verify the count recovers | 3× |
| All pipelines fail simultaneously, and a runner image or shared dependency was updated | Environment regression, not test regression | Propose pinning the previous image | 2× |
| One test flakes >10%, and its flakes cluster on one runner class | Resource contention on that class | Route to the runner-infra owner; suggest a temporary skip with expiry | 1×, unverified |
| Green locally, red in CI, and the test reads wall-clock or network | Hermeticity bug in the test | Route to the test owner via CODEOWNERS | 2× |

The rows differ in how far they can be trusted. The contention row is marked unverified, and unverified rows are hypotheses, not conclusions.

They also differ in where the fault lies. The hermeticity row places the bug in the test and says it is not an infra incident, while the other three point to a filter, the environment or a runner class. The same reference advises pulling the full log of one representative failure from the log store instead of reading only its summary line, since OOM, timeout and image-pull failures constantly pass for test failures.